**Dependencies in the mcp-builder package.json template**

The package.json template in the mcp-builder skill's Node/TypeScript MCP guide, published in Anthropic's anthropics/skills repository, lists three dependencies and three devDependencies with these version ranges:

```json
"dependencies": {
  "@modelcontextprotocol/sdk": "^1.6.1",
  "axios": "^1.7.9",
  "zod": "^3.23.8"
},
"devDependencies": {
  "@types/node": "^22.10.0",
  "tsx": "^4.19.2",
  "typescript": "^5.7.2"
}
```

The SDK range is a v1 range because the guide covers v1 of the TypeScript SDK. It is to be used only for projects that already depend on v1, and new servers are directed to the v2 guide.